The Consensus connector, which gives Claude access to peer-reviewed scientific literature, can narrow its search results in four ways. Its Claude marketplace listing names publication year, study design, human studies, and field of study. As examples of study design, the listing gives randomized controlled trials, meta-analyses, and systematic reviews.